The analyzer, a subagent used when hill-climbing a Claude-powered app on an eval, is asked to find the train cases doing worst on the target metric, plus a couple doing best for contrast. It names the single behavior that most often costs the metric and proposes one concrete change as a unified diff. The diff may touch several places, but every hunk must serve that behavior. If even a full fix would land inside the noise floor, the analyzer says so and proposes no change.